Silence on two fronts puts an end customer at risk under Enterprise Frontier Safeguards (EFS) on Amazon Bedrock. If reports of possible misuse, called Safety Cases, sit with no response while Anthropic is also unable to get in touch with the platform serving that customer, the customer might be shut out of the Claude models that EFS covers. Requests to have access returned go from the platform to its Anthropic account team.